**Questions and answers: AIOA and the agent platform at Mizuho Financial Group**

*What does AIOA stand for?*
AIOA is the AI Oriented Architecture. It is one of the two main subjects of Mizuho Financial Group's session at Code with Claude, and the other is an agent platform.

*Who built AIOA and the agent platform, and for what requirement?*
The Code with Claude session description credits both to the speakers, Tatsuto Fujii and Kentaro Someya, who walk the audience through them. It says that they were built to satisfy governance and auditability at a financial-grade level.

*Is Mizuho's goal simply to make existing work more efficient?*
Not according to the description, which says that the group is "redesigning banking operations on the premise of AI, not just using generative AI for efficiency." The wording treats efficiency as only part of the picture and presents the redesign as work in progress.

*Which tools appear in the session's examples?*
Claude Code, Skills, MCP (the Model Context Protocol) and a custom harness are the four that the description lists. They feature in real examples of getting beyond the PoC stage. A PoC, or proof of concept, is a trial build meant to show that an idea is workable.

*Whose point of view does the session take?*
It takes two. Fujii and Someya's session covers the material from the management side and also from the development floor.